`extract_form_structure.py` is the script that the pdf skill's FORMS.md, in Anthropic's anthropics/skills repository, uses to pull text labels, lines and checkboxes out of a PDF that has no fillable fields. FORMS.md warns that this extraction may not detect every form element, and it lists three common cases. Circular checkboxes are missed because only square rectangles are detected as checkboxes. Complex graphics, meaning decorative elements or non-standard form controls, may go undetected. Faded or light-colored elements may not be extracted either.

```
python scripts/extract_form_structure.py <input.pdf> form_structure.json
```